Every runbook on Dmitri's operations team follows one markdown template with clear headers. It bothers him that his retrieval tool cuts them at arbitrary points, mixing the end of one procedure with the start of another.

Structure-based chunking suits these files. In RAG (Retrieval Augmented Generation), chunking breaks documents into pieces that get retrieved into prompts, and the structure-based strategy splits on structural elements such as markdown headers. The chunks then line up with the document's natural organization. According to the Claude Academy course "Claude with Amazon Bedrock", this can produce excellent results on consistently formatted documents.

The condition is that Dmitri needs guarantees about document structure. If teammates later add plain text files or inconsistently formatted notes, structure-based chunking won't work reliably on them, and character-based chunking is the more dependable fallback for those files.